# From unstructured proposals to a structured decision

Competing proposals are hard to compare by hand. A buyer has to read through multiple PDFs, keep track of different pricing structures, note which items are included and which are add-ons, and catch differences in contract terms that sit in the fine print. Claude takes over this work. The user uploads the proposals to a chat and explains what matters for the decision. Claude then reads every proposal in full, pulls out pricing and terms, picks out the differences that affect the choice, and lays the result out side by side in a spreadsheet.

The underlying ability is general: Claude reads unstructured documents, extracts what matters and produces a structured comparison. For that reason the workflow is not tied to one kind of purchase. It applies to any set of competing proposals, including offers from software vendors, insurance quotes and contractor bids.

Pricing structure shows why extraction is useful beyond the first spreadsheet. One payroll vendor may charge a flat rate while another charges per employee, and which of the two is cheaper can depend on the size of the team. Claude can take the figures from the proposals and build a financial model that projects future costs as the business scales. A user might ask for the breakeven point, meaning the team size at which the flat rate becomes cheaper than the per-employee model, along with a chart of total cost as the team grows from 20 to 50 employees.